Which rate limits are configured for an organization on Claude Platform, and which for its workspaces? Administrators gained a way to answer both questions from code on April 24, 2026, when Anthropic shipped programmatic querying of those configured limits. The interface that returns this information is the Rate Limits API.